A Claude Enterprise organization with more than 20 RBAC Roles will not see them all in a default call to List Connector RBAC Roles, part of the beta Connectors API, because pages hold 20 entries unless told otherwise. Any size from 1 to 100 can be requested with `limit`. To fetch the following page, copy the response's `next_page` token, a string or null, into the `page` query parameter and treat it as opaque.